**Q: Two chat windows, one Agent Skill. Which Claude does what?**

The recommended setup gives each instance its own job. An Agent Skill is a set of instructions in a `SKILL.md` file, and the instance you write it with is called "Claude A." Claude A acts as the expert: it helps you design the instructions and refine them later. The second role, "Claude B," is the agent that has the Skill loaded and uses it to carry out real tasks, which is how the Skill gets tested. You move between the two. You build or revise with Claude A, hand work to Claude B, watch what Claude B does, and carry those observations back to Claude A for the next revision.